Halfway through wiring Claude Desktop to Salesforce, an IT administrator named Keiko is looking at a sign-in form that asks for a client ID. She messages the company's Salesforce admin: "Which value goes here, and do you need to send me the secret too?"

The value is the **Consumer Key** of the agent that the Salesforce admin registered for Claude Desktop in Salesforce's Headless Toolkit App. Keiko enters it as the OAuth client ID of the Salesforce entry among the managed MCP servers. In the Enterprise Admin Console it goes in the **Client ID** field, with **OAuth** set to **Bring your own client**. In managed configuration it is the `clientId` value inside the entry's `oauth` object.

The consumer secret doesn't have to be sent. The agent is registered to run on each user's local machine, and an agent of that kind doesn't need it.